Running Claude Mythos 5 with `status: "running"` tool results works on Amazon Bedrock, yet that model is missing from the Amazon Bedrock (bedrock-runtime) list. The reverse holds for four others. Claude Sonnet 5.6, Claude Opus 5.6, Claude Mythos 5.2 and Claude Fable 5.2 accept such results on bedrock-runtime, through InvokeModel rather than Converse and outside AWS GovCloud, and aren't listed for Amazon Bedrock. Those five models are where the two Bedrock lists for async tools on the Messages API differ.